**Counting workers that recently polled an environment's queue**

To learn how many workers asked an environment's queue for work during the past 30 seconds, the poll requests first need to include `worker_id`, because the count depends on it. The figure then comes from the Claude API's beta endpoint `GET /v1/environments/{environment_id}/work/stats`, known as Get Queue Statistics. Within its `BetaSelfHostedWorkQueueStats` response, the count is held by `workers_polling`, whose value can be either a number or null.